**Mid-turn, whose tool definitions count: the ones from my first request, or the ones I attach when returning a result to Claude's paused code?**

The ones on the continuation. With programmatic tool calling on the Claude API, where code Claude wrote calls your tools from a code execution container (`code_execution_20260120` or later), the `tools` array on the request carrying your `tool_result` sets what is usable for the rest of the turn. That applies to two consumers: Claude itself and the code that is running. Suppose the script will call `query_database` again after resuming; its definition needs to be on that request. For this reason, repeat the same array you sent originally, including the code execution tool, which has to be present for the paused code to resume.